A scheduler arrives to find a key machine down and a job about to run late. He would like a concrete suggestion waiting for him, but he does not want anything in his schedule changed overnight.

In Anthropic's Claude for Manufacturing plugin, the `daily-production-report` skill proposes a reschedule or changeover move for each significant exception in the morning report. The proposal states four things: the specific move, what it displaces, what still misses its date, and what was checked versus not checked. Claude is told to read `reference/reschedule-scope.md` before writing it, and the scope is limited to one or two traced moves.

The skill's rule on the result is short: "Drafted for the scheduler. Never applied." The skill writes nothing to any system of record, so his schedule stands as he left it until he acts on the draft.